PDB entry 5IUS shows human PD-L1 in complex with an engineered high-affinity variant of its receptor, PD-1. The structure was solved by X-ray at 2.9 Å. In the Binder Gauntlet sample, part of Anthropic's life-sciences GitHub repository, it is fetched as `target/5IUS.cif` and serves as the second positive control. It shows the same face of PD-L1 bound more tightly.